An operations manager at an insurer wonders whether other financial firms use an AI model only for reading and summarizing, or whether it has reached work like hers. Anthropic addressed this in its May 5, 2026 article "Deploying Claude across financial services." According to Anthropic, firms across the industry were running Claude in six kinds of work: research, deal work, underwriting, claims, model reviews, and month-end close. Underwriting and claims, her own territory, are both on that list. Anthropic added that most of these firms were using more than one Claude product, drawing on options such as Claude for chat and research, Claude Cowork, Claude Code, Claude for Microsoft 365, the Claude Platform, and Claude Managed Agents.